**User identification in MCP elicitation**

Elicitation is the Model Context Protocol (MCP) feature that lets a server ask the user for additional information through the client. Under the 2026-07-28 MCP specification, a server that uses elicitation MUST NOT rely on user identification provided by the client unless the server has verified it. The reason is that such identification can be forged. For establishing who the user is, servers SHOULD instead follow MCP's security best practices.